To learn who did what, when, and where, a client reads a few fields on each activity record. The `actor` object identifies who acted; a `user_actor` has `email_address`, `user_id`, `ip_address`, and `user_agent`. The event kind is in `type`, for example `claude_chat_created`, which comes with fields like `claude_chat_id` and `claude_project_id`. Time is in `created_at`, the organization is in `organization_id` and `organization_uuid`, and `id` identifies the record. Such records fill the `data` array, alongside `has_more`, `first_id`, and `last_id`, in a response from the Activity Feed of Anthropic's Compliance API.